One terminology glossary serves every job at a translation agency, but subtitling jobs should favor the short variants while product manuals need the full terms. The developer has been rewriting the glossary's overall description to suit whichever job runs next.

Claude Managed Agents offers a per-session place for this. When a memory store (beta; a collection of text documents that persists across sessions) is attached at session creation, its resource entry can carry an optional `instructions` field telling the agent how to use that store in this session. The agent sees it next to the store's `name` and `description`, which stay the same for every job. In the Python SDK:

```python
resources=[
    {
        "type": "memory_store",
        "memory_store_id": store.id,
        "access": "read_only",
        "instructions": "Subtitle job: prefer the short variant of each term.",
    }
]
```

The text is capped at 4,096 characters, so the terms themselves belong in the store's memories.